**Q: Minimum Claude Desktop version for Auto mode after February 2027? Bedrock, 3P deployment, some SSH hosts.**

The minimum is 19.9903.1. Update Claude Desktop to that version or later on every device before Claude Code's built-in safety check ends on February 16, 2027, at 10 AM Pacific Time (18:00 UTC). That check reviews Claude's Auto mode actions when the model provider doesn't. After it ends, turns in Auto mode can fail on earlier versions.

Order matters if you install Claude Code on the SSH hosts yourself: update those hosts first, then the desktop app. The update is one of two preparation steps for Claude Desktop on 3P with Amazon Bedrock. The other is confirming that your provider reviews actions for each model that users can select.